Read-only, scoped access is the connector setup that most organizations deploying Claude Enterprise land on. A connector gives Claude access to another application, such as a drive or wiki. Under this setup Claude can see the system but cannot change it, and the connector goes to the groups whose work lives in that system. The exception applies when two conditions hold together: a group's workflow clearly needs Claude writing into the system, and the group's risk owner is comfortable with that.